**The starting config of 00-warmup**

The starting config of the `00-warmup` breakout in Anthropic's agent-sdk-workshop repository has tools, subagents and memory all turned on. Running it unchanged is the first suggested step, and the result should feel like Stage 3 of the workshop's guided demo, which uses the same company-briefing task and the same companies.

```bash
./workshop breakout 00-warmup
```